**Q: Our cloud provider uses its own model identifiers. How do I make Claude Code send those instead of Anthropic's model IDs?**

Use the `modelOverrides` setting. It is an object whose keys are Anthropic model IDs and whose values are provider-specific model IDs, such as Amazon Bedrock inference profile ARNs. Once a mapping exists, each entry in Claude Code's model picker uses its mapped value when it calls the provider API.

The key works in any Claude Code settings file: user (`~/.claude/settings.json`), project (`.claude/settings.json`), local (`.claude/settings.local.json`), or the managed settings your organization deploys. It is unset by default, so nothing is remapped until you add it.